**I've got a damaged PDF. I assumed Anthropic's PDF skill would fix it with some pypdf code, right?**

No, the repair isn't done in Python. For corrupted files, the PDF skill's advanced reference (`skills/pdf/REFERENCE.md` in the anthropics/skills repository) turns to qpdf, a command-line tool, and runs two commands under the comment "Use qpdf to repair":

```bash
qpdf --check corrupted.pdf
qpdf --replace-input corrupted.pdf
```

The order is `--check` first and `--replace-input` second, each given the damaged file's name, here `corrupted.pdf`. pypdf does appear among that reference's troubleshooting examples, but for a different problem: decrypting password-protected PDFs.